A real estate brokerage's IT administrator wants to manage, by script, the numbers that the account shows on outgoing Zoom Phone calls. The script will add numbers, list the current ones and remove retired ones.

Zoom calls these an account's customized outbound caller ID phone numbers. The Zoom plugin in Anthropic's knowledge-work-plugins repository covers them in its granular-scopes reference, which maps Zoom API endpoints to granular OAuth scopes (per-endpoint permission strings). According to the reference, adding uses `phone:write:customized_number`, listing uses `phone:read:list_customized_number`, and deleting uses `phone:delete:customized_number`, each with an `:admin` or `:master` suffix. The `:admin` forms are:

```
phone:write:customized_number:admin
phone:read:list_customized_number:admin
phone:delete:customized_number:admin
```

The `:master` forms swap only the last part, as in `phone:write:customized_number:master`. The list scope ends in the singular `customized_number`, which he copies exactly.